The copied activity types in the Compliance API Activity Feed number exactly ten. A copy is an entry recorded for a linked organization that the original activity applies to.

* Sign-in or sign-out: `sso_login_succeeded`, `magic_link_login_succeeded`, `social_login_succeeded`, `user_logged_out`
* Failed sign-in: `sso_login_failed`, `magic_link_login_failed`
* Security setting change: `org_sso_toggled`, `org_domain_sso_enforcement_updated`, `org_connector_domain_guard_updated`, `org_compliance_api_settings_updated`

Activities that predate December 2026 have no copies, and the feed does not create them afterward.